**Q: Where should my error handling for bad mounts go in a Claude Managed Agents app? I had it in the event loop, figuring the container has to boot before anything gets checked.**

Move it to the `sessions.create()` call. Session creation is where Claude Managed Agents resolves a session's resources, such as a mounted file or a `github_repository` mount. A bad mount surfaces at that point, before any tokens are consumed.

The assumption about the container is the part to correct. Resolving resources and provisioning the sandbox (the container where the agent's tools execute) are separate things, and creating the session does only the first. A successful create call tells you that the resources resolved, but it does not itself provision the sandbox.